A museum's visitor guide app, which uses Claude to answer questions, draws on two collections. The first is a set of book-length exhibition catalogues, where the app sometimes needs one passage and sometimes the whole catalogue. The second is an archive of artwork photographs, wall captions and filmed curator talks. So far the developer has typed descriptions of each picture and clip by hand so that text search can find them.

Both collections can be searched with embeddings, vectors that let a program measure similarity of meaning. Claude Platform does not include an Anthropic embedding model; Voyage AI by MongoDB is one outside provider, and two of its models match these needs. For the catalogues, `voyage-context-4` is the choice for chunk-level and document-level retrieval, where a chunk is a piece of a longer document. For the archive, `voyage-multimodal-3.5` is the choice for text, images and video.